**Organization settings > Git providers**

Git providers is the page in Claude's Organization settings that holds the GitLab configuration needed for GitLab-synced plugin marketplaces on Team and Enterprise plans. The configuration has to exist before the marketplace is added, and this applies to gitlab.com as well as to self-managed instances. The hostname in the marketplace URL must match a configured GitLab hostname exactly.